`enabled: false` turns off a built-in tool in Claude Managed Agents (beta). It is set in the tool's own entry in the `configs` array of `agent_toolset_20260401`, where `name` identifies the tool. Tools in the toolset are enabled by default, so the others stay on. This JSON disables both web tools:

```json
{
  "type": "agent_toolset_20260401",
  "configs": [
    { "name": "web_fetch", "enabled": false },
    { "name": "web_search", "enabled": false }
  ]
}
```